**What is the Circleback plugin in the Claude marketplace? I keep seeing the name and can't tell what it's for.**

Circleback is a plugin listed in the Claude plugin marketplace, where it is described as a "conversational context integration." In plain terms, it brings the record of your conversations with other people into Claude Code. The listing names four kinds of material that it carries over: your meeting notes, your transcripts, your emails and your calendar events. A developer who has the Circleback plugin installed can search and access that material directly from Claude Code.